**What to prepare before transcribing images in a Python notebook**

Sending images to Claude from a notebook takes a way to encode files, a client for making requests, and a chosen model. The `base64` module covers encoding, `client = Anthropic()` from the Anthropic Python SDK covers requests, and `claude-opus-5-5` is the model. `IPython` is installed as well, and it displays the images.

```python
%pip install anthropic IPython
```

```python
import base64
from anthropic import Anthropic
client = Anthropic()
MODEL_NAME = "claude-opus-5-5"
```

These are the opening steps of the Claude Cookbook's document transcription notebook, published on March 3, 2024.